Aisha maintains a research assistant built on Managed Agents. One afternoon an agent picked its work back up, and she can't tell whether a user's message or an operator raising the spending limit caused it.

The Claude API's OpenTelemetry traces separate the two cases. Each turn, meaning the agent's work on a session thread for one trigger, has an `anthropic.session.turn` span. The API's `anthropic.sessions.events.send` span has as children the turn spans for each turn that starts because of the request's events. The API's `anthropic.sessions.update` span has a turn span for each turn that resumes because the request raises or removes the session budget.

Aisha opens the afternoon's turn and checks which of the two spans it sits under. Both can also have MCP client spans as children. One level up, each matching Anthropic SDK span has the API span for that request as its child.